**Prompt review: four requests for Claude in Microsoft 365**

A colleague drafted four requests for the Claude add-in in Excel and Word. Each is shown below with a stronger version and the reason for the change.

**1. In Excel.** Draft: "Look at Q3."
Revised: "Pull the actuals from the Q3 sheet, compare them to the Q3 plan in the same workbook, and write the variance commentary in column F next to each line item."
The revision tells Claude which data to compare and where in the workbook the commentary belongs.

**2. From Excel to PowerPoint.** Draft: "Make some slides."
Revised: "Take the analysis I just did in Excel and turn it into a three-slide deck for the QBR, using our deck template."
QBR stands for quarterly business review. Claude builds the deck in the slide master, with native, editable charts that hold the updated Excel numbers.

**3. In Word.** Draft: "Summarize this."
Revised: "Draft the executive summary based on the body of this memo and the source data referenced in the appendix."
Claude in Word can pull context from connected sources to ground a draft, so the request should point at them. It drafts, revises and reformats in place, and it works with comments and tracked changes.

**4. From Word to Excel.** Draft: a long message that retyped every assumption from a client brief.
Revised: "Build the market-sizing model behind option 2."
The retyping was unnecessary. Excel opens, the assumptions come from the brief Claude just read in Word, and the result is a multi-tab model with formulas that can be inspected.